A sales operations manager is about to share a Claude Cowork skill that gets reps ready for customer renewal calls. He has called it `meeting-prep` since the day he made it. Then he looks through his organization's plugins directory and notices that other departments had the same idea for their own skills.

Shared Claude Cowork skills and plugins should be named specifically. A generic name like `meeting-prep` may collide with three other meeting-prep skills across the organization's plugins directory. A name like `sales-customer-renewal-prep` won't. The longer name says which team the skill serves and which kind of meeting it covers. He should rename the skill, and give the plugin that bundles it an equally specific name, before handing it to whoever owns the organization's private marketplace.